**Where to read a code such as `cmek_key_disabled`**

A client that fetches Message Batch results from the Claude API and needs to know which specific error occurred should look in the response body, since every code listed for the endpoint shares HTTP status 400. For `GET /v1/messages/batches/{message_batch_id}/results`, a code such as `cmek_key_disabled` is found inside the body's `error` object, within `details`, under the key `error_code`. Written as a full path, the field is `error.details.error_code`.